A platform engineer's company reaches Claude through Vertex, and her developers kept asking for something quicker than standard speed in Claude Code. The feature they were after is fast mode. Claude Code 2.1.322, released on November 10, 2026, added fast mode on Vertex in three regions: global, us and eu. Her first checks are therefore the installed version, shown by `claude --version`, and whether the team uses one of those regions. The release also defined what happens on a refusal: if Vertex turns down fast mode, Claude Code falls back to standard speed. One day earlier, version 2.1.321 had changed the fast mode labels in `/fast`, `/config` and `/model` to name the current model when that model supports fast mode, so developers can look there to see whether theirs qualifies.